Before launching a logistics agent, architect Oleksandr asks his team where its memories will be kept and whether they can switch that choice later if plans change.

For a memory store in the Managed Agents beta of the Claude API on Amazon Bedrock, the optional `backend` body parameter of `POST /anthropic/v1/memory_stores` answers the first question: it sets where the store's memories are kept. Leaving `backend` out, or sending `null`, has the same meaning as sending this:

```json
{"name": "Route Notes", "backend": {"type": "managed"}}
```

The answer to the second question is no. The backend is fixed at creation and can't be changed afterwards, and the `backend` field in the returned object never changes. Oleksandr's team should treat it as a decision made once per store.